# Code review: an admin script on the Anthropic TypeScript SDK beta organization API

The script under review should write a spend limit, update an RBAC (role-based access control) group, and fetch analytics for chat projects, plugins and connectors. `client` is an SDK client instance, and `params` stands for each call's parameter object.

```ts
const org = client.beta.organization;
await org.spendLimits.create({ ...params });          // (1) wrong
await org.rbacGroups.set(rbacGroupID, { ...params }); // (2) wrong
await org.analytics.projects.list({ ...params });     // (3) other projects method
await org.plugins.list({ ...params });                // (4) not analytics
await org.analytics.connectors.list({ ...params });   // (5) correct
```

1. `spendLimits` has neither `create` nor `update`. Use `set({ ...params })`, a POST to `/v1/organizations/spend_limits` returning `BetaSpendLimit`.
2. `rbacGroups` follows the opposite convention. `update(rbacGroupID, { ...params })` posts to `/v1/organizations/rbac_groups/{rbac_group_id}`, `create({ ...params })` posts to `/v1/organizations/rbac_groups`, and `retrieve(rbacGroupID)` is a GET on the ID path. Each returns `BetaRBACGroup`. `list({ ...params })` returns `BetaRBACGroupsPageCursor`, and `delete(rbacGroupID)` returns `BetaDeletedRBACGroup`.
3. This line calls GET `/v1/organizations/analytics/projects` and gets `BetaAnalyticsSessionProjectActivitiesPageCursor`. The chat variant is `analytics.apps.chat.projects.list`, which calls GET `/v1/organizations/analytics/apps/chat/projects` and gets `BetaAnalyticsProjectActivitiesPageCursor`.
4. `org.plugins.list` requests `/v1/organizations/plugins`. Plugin analytics come from `analytics.plugins.list`, a GET to `/v1/organizations/analytics/plugins` returning `BetaAnalyticsPluginActivitiesPageCursor`.
5. No change is needed. The call is a GET to `/v1/organizations/analytics/connectors` returning `BetaAnalyticsConnectorActivitiesPageCursor`.

Corrected version:

```ts
const org = client.beta.organization;
await org.spendLimits.set({ ...params });
await org.rbacGroups.update(rbacGroupID, { ...params });
await org.analytics.apps.chat.projects.list({ ...params });
await org.analytics.plugins.list({ ...params });
await org.analytics.connectors.list({ ...params });
```